**Q: What goes wrong when my schema marks a field required but the clinical note doesn't contain it?**

The catalog of failure modes in Anthropic's clinical-note-extract skill (`failure-modes.md`, in the anthropics/healthcare repository) calls this required-field fabrication, its failure mode 2. As the catalog describes it, the extracting model completes the missing field. It gives two examples: "June 2020" becomes "2020-06-01", with a day the note never stated, and a redacted drug name is replaced with a plausible drug. The skill's guard is Rule 2, null by default. Under this design a value that the note lacks comes back as an explicit null with a reason instead of a guess.